**The description in an invalid header message**

Claude Code's invalid header messages have parts separated by `·`, and the text after the second `·` describes the problem:

```text
Invalid auth token · Fix external auth token · Invalid Authorization header value from ANTHROPIC_AUTH_TOKEN: it contains a line break at character 41 (120 characters on 2 lines).
```

Character positions start at one. Claude Code assembles the description from fixed phrases and character counts, which means the value itself never appears in it.